**Q: Is choosing Fable as my Claude Code advisor the same as choosing any other model, or is there an extra step?**

On some plans there is an extra step. The advisor is the second, typically stronger model that Claude consults at key moments in a task, and using Fable in that role can also require your consent to bill Fable usage to usage credits.

The requirement depends on your plan, so it doesn't apply to every account. Where it does apply and you haven't yet consented, requesting Fable with the `--advisor` launch flag makes Claude Code exit with an error, while a background session starts without the advisor instead. The advisor is deprecated and turns off in January 2027.